Installing a package locally is acceptable for a Skill in Claude Code, yet the same step cannot happen on the Claude API, where only pre-installed packages exist. On claude.ai, user or admin settings decide whether the network is reachable. Anyone building Agent Skills, Claude's reusable packages of instructions and resources, should design for the place where the Skill will be used. These per-surface differences are called runtime environment constraints.